Helen, who schedules film shoots, pasted a weather add-on's settings into an editor window, switched back to Claude's desktop app and asked about Sacramento. No lookup happened. She installed the app months ago and has had it open all day.

Testing a Model Context Protocol (MCP) server with Claude for Desktop involves steps before and after the edit. First, the app should be installed from https://claude.ai/download or, if it is already present as in Helen's case, updated to the latest version. Second, once the server has been added under the `mcpServers` key in `claude_desktop_config.json`, the file is saved and Claude for Desktop is restarted.

Helen updates the app, saves her edit and restarts. She then asks "What's the weather in Sacramento?", and Claude for Desktop should call the tools in her `weather` server, which handles US locations only.